**My prompts aren't changing, so my token counts and cost estimates from Claude Haiku 4.5 should carry over to Claude Haiku 5.5, right?**

They won't. Identical text counts as more tokens on Claude Haiku 5.5, approximately 30 percent more than on Claude Haiku 4.5, with the exact increase depending on content. Large images also count as more visual tokens, and that raises cost.

There is a second change: a Messages API request that leaves out the `thinking` parameter runs with adaptive thinking on Claude Haiku 5.5.

Count your prompts again with `model` set to `claude-haiku-5-5`, then revisit your `max_tokens` limits and cost estimates. A `max_tokens` value tuned for Claude Haiku 4.5 might cut off equivalent output.